**Q: What's in a `code-reviewer` report, and how are issues grouped?**

The README for Anthropic's Feature Development Plugin lists four kinds of output for the `code-reviewer` agent, which reviews code for bugs, quality issues and project conventions:

- critical issues, at confidence 75-100
- important issues, at confidence 50-74
- specific fixes with file:line references
- references to project guidelines

Issues are therefore grouped into two bands by confidence score. The README also describes the agent's confidence-based filtering as only reporting high-confidence issues of ≥80, so both sets of numbers appear in its description. The project guidelines that the agent checks for compliance are those in CLAUDE.md.